**Change-window log: Claude Enterprise gets its AWS KMS key**

These notes were kept by an Owner adding a customer-managed encryption key (CMEK) in claude.ai.

**09:00** Opened the **Add key** dialog under **Encryption keys** and reached the ARN screen. Claude identifies an AWS KMS key by its ARN, which our AWS admin copied from `KeyMetadata.Arn` in the `aws kms create-key` output.

**09:04** Before pasting anything, compared the dialog's **Organization ID for the key policy** with the value under `kms:EncryptionContext:anthropic:org_uuid` in the key policy. They match. The policy uses the UUID without the `org_` prefix.

**09:06** Paused for a last go-ahead from the team. On Claude Enterprise, adding a key is irreversible: no removal, no replacement.

**09:08** Pasted the ARN into **KMS key ARN** and clicked **Add**. The check may run as long as 30 seconds. Agreed beforehand that if **The encryption key couldn't be added.** showed up, we would find the cause and then retry.

**09:09** **Encryption key configured.** appeared. Clicked **Done**.

**09:15** A colleague asked whether last month's data is now under our key. The key protects data written from this point forward, and existing data stays under Anthropic's key.

**09:30** Sent the staff notice, because adding the key turns off or changes some features for every user in the organization and they need to know which ones:

> Our Claude Enterprise organization now uses our own encryption key for newly written data. Some features have been turned off or work differently for everyone. The list of affected features is attached.

**09:40** Reminded the AWS admin that deleting this key would leave Anthropic unable to recover the data it protects.